**File transfer and interactive content settings in Claude Desktop on 3P**

Moving files to and from managed Model Context Protocol (MCP) servers is controlled per direction in Claude Desktop on 3P (third-party deployments). "Allow file uploads to managed MCP servers" is the key `mcpFileUploadsEnabled`, and "Allow file downloads from managed MCP servers" is `mcpFileDownloadsEnabled`. Letting members add files with @ is handled by `mcpFileMentionsEnabled`. The setting that the app calls "Interactive content" corresponds to `mcpAppWidgetsEnabled`. These four Connectors keys work with the Admin Console as well.